During code review at a drone-survey company, someone spots a `10` copied from the Python worker into the TypeScript one. Both were meant to refresh the agent's site notes every ten seconds.

The number needs converting. On self-hosted Claude Managed Agents (beta), `EnvironmentWorker` syncs memory stores (files that Anthropic keeps and copies into the sandbox) at an interval whose unit depends on the SDK:

| SDK | Unit | 10 seconds |
|---|---|---|
| Python | seconds | `memory_sync_interval=10` |
| TypeScript | milliseconds | `memorySyncIntervalMs: 10_000` |
| Go | duration | `MemorySyncInterval: 10 * time.Second` |

A bare `10` in TypeScript means 10 milliseconds, far under the 5 s minimum. When the option is left out, the interval is 15 s. A shorter interval shrinks the window in which local notes can be stale, and the price is a higher number of memory-store requests.